A corporate trainer is planning next quarter's staff sessions and wants an overview of everything Anthropic has published on its learning site. Her first result shows no individual lessons, and she suspects something is missing.

Claude builds that overview with `list_content`, one of the read-only tools in the Claude Academy connector. The tool lists what is published on Claude Academy (academy.claude.com). Individual lessons appear in the list only on request, which is why her first overview left them out. Nothing was lost. If she wants lesson-level detail for her schedule, she asks Claude to include individual lessons, and `list_content` can then add them to what it returns.